**Questions and answers about what comes with AdWhispr Ads & Marketing Agent**

*What does the plugin include?*
The Claude marketplace page for AdWhispr Ads & Marketing Agent shows six items: `ads-manager`, `agency-multi-account`, `brand-vs-brand`, `budget-reallocation`, `campaign-review` and `chatgpt-ads`.

*Which item looks at how a user's own campaigns are performing?*
`campaign-review` does. By the listing's account, it reviews, manages and optimizes the user's own ad campaigns in a set order. Real performance numbers come first, and the changes that follow from them come second. Those changes can be to budget or targeting, or they can pause or resume a campaign.

*Can the plugin compare other companies' advertising?*
Yes, through `brand-vs-brand`. When a user names two competitors or asks how two brands compare, it sets the two ad strategies side by side. The comparison covers four points: ad volume, longevity, format mix, and which angles each brand leans on.

*Does it handle advertising inside ChatGPT?*
That is the job of `chatgpt-ads`, which is meant for users who want to advertise on ChatGPT or run OpenAI ads. ChatGPT ads (OpenAI Ads) can be launched and managed from the chat. The listing gives their format as chat-card ads and their targeting method as context-hint targeting inside ChatGPT.